Each project tag key in the Claude API has a list of values, and reading that list takes a GET request to the key's `/values` path. The values are sorted by their lower-case form. That differs from the listing of the organization's tag keys, which is ordered newest first. The beta endpoint that returns the values is List Project Tag Values, documented under Apps in the organization reference.

```
GET /v1/organizations/apps/project_tag_keys/{project_tag_key_id}/values
```